A florist's delivery-note agent has a script that Claude's API turns away. The developer reasons that the rule is about keys, so a token should slip past it, and starts reworking how the script signs in.

The rework may change nothing. On Claude Managed Agents (beta), the Claude API rejects certain listed calls from cloud sandboxes with `limited` networking, and API keys are not the only credentials involved. Claude API access tokens and other Claude credentials can also fail on the listed calls.

One swap is ruled out explicitly: if the script uses another organization's key, do not replace it with an API key or access token from the session's organization, which is the Claude organization running the session. The dependable step is to move the call out of the sandbox. If it cannot move, the developer can check whether the organization that owns the credential can be trusted.